# `basic` versus `full`: the two views of `anthropic_beta_memories`

When the Anthropic Terraform provider's `anthropic_beta_memories` data source lists a memory store, its `view` argument decides whether the text of each memory comes along. The argument accepts "basic" or "full", and `basic` is the default.

| | `view = "basic"` | `view = "full"` |
|---|---|---|
| Default | Yes | No |
| `content` | `null` | The memory's UTF-8 text |
| `content_size_bytes` | Set | Set |
| `content_sha256` | Populated | Populated |

Choosing `full` also brings a paging limit: a page of results then holds at most 20 items. The text of any one memory has a maximum size of 100 kB (102,400 bytes).

Two attributes describe the content under either view. `content_size_bytes` reports how large the content is, counted in UTF-8 bytes. `content_sha256` is the SHA-256 digest of those same UTF-8 bytes, written as 64 lowercase hex characters.

Because the server applies no normalization before hashing, a client that holds its own copy of a memory can compute the identical digest locally. That local hash has two uses: checking whether the copy is stale, and supplying the value for a `content_sha256` precondition on an update. A staleness check therefore works with the default view, while reading the text itself requires `full`:

```hcl
data "anthropic_beta_memories" "with_text" {
  memory_store_id = "memstore_..."
  view            = "full"
}
```